Need a specific file format from something Claude built from a template? PDF is offered for docs, decks, and designs. PowerPoint is offered for decks and designs. Word, Markdown, and Google Docs are for docs, while an editable file in Google Slides comes from a deck. A design can also become a .zip or standalone HTML, or be sent directly to another tool, and an animation becomes an MP4 video. For any of these template-based artifacts, the control to click is "Export."